`prepare_screenshot` is a Python helper in the quick-reference code of Anthropic's May 13, 2026 article "Best practices for computer and browser use with Claude." It resizes a screenshot with PIL's `Image.LANCZOS`, saves it as PNG, and returns the base64 string along with the display width and height. Two sizing options appear in it: a fixed 1280x720, labeled simple and reliable, and the `compute_max_api_fit` helper, which picks the largest size that fits API limits and maximizes fidelity.

```python
def prepare_screenshot(screenshot: Image.Image, native_w: int, native_h: int) -> tuple[str, int, int]:
    """Resize a screenshot to fit API limits and return base64 + display dimensions."""

    # Option A: Fixed 720p (simple, reliable)
    display_w, display_h = 1280, 720

    # Option B: Max API fit (maximizes fidelity)
    # display_w, display_h = compute_max_api_fit(native_w, native_h)

    resized = screenshot.resize((display_w, display_h), Image.LANCZOS)

    buffer = io.BytesIO()
    resized.save(buffer, format="PNG")
    b64 = base64.standard_b64encode(buffer.getvalue()).decode()

    return b64, display_w, display_h
```